A music-theory tutor on Claude Sonnet 5.5 validates its message list before sending, and the validator rejects a note that only adjusts how hard Claude works, because the note follows an assistant reply.

On the Claude API, a mid-conversation system message with content must follow a user message (or an assistant message ending in server-tool use), be last or followed by an assistant turn, and never be `messages[0]`. An effort-only message (beta `mid-conversation-output-config-2026-07-01`, subject to platform availability) is exempt when it stands alone and is accepted anywhere:

```json
{"role": "system", "content": [], "output_config": {"effort": <level>}}
```

It should still be added after everything already sent and then kept in place. The exemption ends when it sits next to a system message that has content; both must then follow the placement rules. The validator can skip lone effort-only messages and check the pairs.